**Glossary for building a tool-calling agent with the Anthropic TypeScript SDK**

These terms come up when TypeScript code lets Claude call your functions through the Messages API.

**Tool helpers.** The utilities in `@anthropic-ai/sdk` for creating tools and running them. They let you describe a tool's input in either of two notations, Zod schemas or JSON Schemas.

**`betaZodTool`.** The beta helper for the Zod notation. It is imported from `@anthropic-ai/sdk/helpers/beta/zod` and used together with `z` from the `zod` package.

**Tool runner.** The method `client.beta.messages.toolRunner()`. Once the chosen model produces inputs for a tool, the runner passes them into the matching tool and carries the result back to the model, so your code does not implement that exchange. The method sits in the beta namespace.

**Final message.** The value that an awaited tool runner produces. Its `content` holds the output, as the last lines here show:

```typescript
import { betaZodTool } from "@anthropic-ai/sdk/helpers/beta/zod";
import { z } from "zod";

const client = new Anthropic();

const stockTool = betaZodTool({
  name: "check_stock",
  inputSchema: z.object({ item: z.string() }),
  description: "Check how many units of an item are in stock",
  run: (input) => `There are 12 units of ${input.item} in stock`
});

const finalMessage = await client.beta.messages.toolRunner({
  model: "claude-opus-5-6",
  max_tokens: 1000,
  messages: [{ role: "user", content: "Do we have any staplers?" }],
  tools: [stockTool]
});
console.log(finalMessage.content);
```

**`ANTHROPIC_API_KEY`.** The environment variable from which `new Anthropic()` takes its API key when the `apiKey` option is left out.

**Workload Identity Federation.** An authentication option for the Claude API that exists alongside API keys.